Lucia manages a consulting office and is preparing to introduce an AI agent to her staff. Her checklist has four questions: what the computers need, how access is controlled, what to attempt on day one, and which everyday jobs suit it.

Anthropic's Claude Cowork product guide, dated June 5, 2026, covers each of them for Claude Cowork, the knowledge work agent that runs in the Claude desktop app. The guide goes through setup and system requirements, the permissions model, and what to try first. It also presents seven common Claude Cowork workflows, including research briefs, meeting prep and recurring reports. Lucia can take her first two questions to the parts on requirements and permissions and her third to the part on what to try first. The seven workflows give her consultants examples to compare with their own weekly tasks.